**Memo to the budget owner: why the Claude Mythos 5.2 estimate needs new measurements**

Our spending forecast rests on token counts taken with Claude Sonnet 4.6 (`claude-sonnet-4-6`). Tokens are the units into which a model's tokenizer splits text. I recommend replacing those counts before we approve the move to Claude Mythos 5.2.

**What changes.** Claude Mythos 5.2 uses the tokenizer that Claude Opus 4.7 introduced, as do Claude Mythos 5.1, Claude Mythos 5, Claude Fable 5.2, Claude Fable 5.1 and Claude Fable 5. Usage and billing on these models reflect that tokenizer's counts. The same prompt comes to roughly 30 percent more tokens than on models before Claude Opus 4.7, a group that includes Claude Sonnet 4.6.

**Why the old spreadsheet should not be reused.** Counts measured on a model before Claude Opus 4.7 are the wrong basis for estimating costs on the new model. They are equally wrong for judging whether a prompt fits the context window.

**Why adding 30 percent is not enough.** That figure is approximate, and the actual increase varies with the content. Our own number comes from a direct comparison. Engineering sends a representative request to the Claude API's token counting endpoint, `messages/count_tokens`, with `claude-sonnet-4-6`. They send it again with `claude-mythos-5-2`, the model ID we plan to use, and compare the two `input_tokens` values.

**What the exercise costs.** Nothing, since token counting is free to use. The constraint is a requests-per-minute limit tied to usage tier: 5,000 on Start, 10,000 on Build and 20,000 on Scale. Higher limits can be requested if a full recount needs them.

**One caveat.** Each count is an estimate, and real message creation may use slightly more or fewer input tokens.